**I can't find an async-specific beta flag. What header do I send to use async tools in Claude Managed Agents?**

Send the beta header `managed-agents-2026-04-01`. It is the only beta header listed as required for async tools, the beta feature that lets the agent keep working and replying while tool calls run, so you have no second async-specific value to look for.

The header is required, but you still switch the feature on for each session. When you create the session, set `async_tools` to this value:

```json
{"type": "enabled"}
```

A complete setup has three parts: the `managed-agents-2026-04-01` header, the `async_tools` setting at session creation, and a supported model such as Claude Opus 5.6.